`REPO` and `PR NUMBER` are two lines that the Claude Code Action solutions guide says to always include in a pull request review prompt, for context. In the guide's workflows they open the `prompt` input and take their values from GitHub Actions expressions:

```yaml
prompt: |
  REPO: ${{ github.repository }}
  PR NUMBER: ${{ github.event.pull_request.number }}
```

The review instructions follow these two lines.